**I keep staring at Developer and Limited Developer in the Claude Console and they look the same to me. What's actually different?**

Two permissions separate them. The Developer role can view session traces and download files, and the Limited Developer role's permissions include neither.

Everything else matches. Both roles can use the playground and Claude Code, manage API keys and webhook endpoints, view usage and cost data, manage vaults and credentials, and view MCP tunnels.

To choose, ask whether the person needs to look at session traces or download files. If so, assign Developer. If they only need to build with keys, webhooks, vaults, and credentials, Limited Developer covers that work.